A marketing analyst reports that Claude can no longer read web pages for her, while teammates have no trouble. Their company uses Claude Desktop on third-party (3P) and routes Web Fetch through its own MCP server with `replacesBuiltinTools` in `managedMcpServers`. The support engineer works through the cases in which Web Fetch stops.

Web Fetch is off while more than one entry names `WebFetch` in `replacesBuiltinTools`, and while the value can't be read. It is off for an individual user while the server's connector is switched off in that user's app. A fetch also fails while the server isn't connected. In none of these cases does Web Fetch fall back to requesting the page directly. The analyst had switched the connector off, so she turns it back on.